**Self-test: reading an Anthropic PHP SDK version number**

Each question gives a version of the Anthropic PHP SDK or a requirement, and the answer follows directly.

**1. A project is pinned at 0.27.0 (2026-06-06). Which Opus models had been added since mid-April 2026?**
Both `claude-opus-4-7` (0.16.0, 2026-04-16) and `claude-opus-4-8` (0.25.0, 2026-05-28) had been added. The pin also includes 0.26.0 (2026-06-05), which marked Claude Opus 4.1 as deprecated.

**2. What would the next release give that project?**
Version 0.28.0 (2026-06-09) added `claude-mythos-5` and `claude-fable-5`.

**3. Which came first, `claude-sonnet-5` or `claude-opus-5`?**
Support for `claude-sonnet-5` came first, in 0.33.0 on 2026-06-30. Support for `claude-opus-5` followed in 0.40.0 on 2026-07-24.

**4. A project upgrades to the release that added `claude-opus-5`. Does it know the `model_context_window_exceeded` stop reason?**
Yes. That stop reason was added one day earlier, in 0.39.0 (2026-07-23).

**5. Does that same 0.40.0 installation support dreaming and `output_behavior`?**
It supports dreaming, which was added in 0.37.0 (2026-07-16). It predates `output_behavior`, which 0.42.0 (2026-08-13) added to dream creation as the choice between a new memory store and an in-place update of the input store.

**6. What is the earliest release that combines `claude-sonnet-5` with `output_behavior`?**
The answer is 0.42.0, since the parameter is the later of the two additions.